**Can I combine an allow list and a block list for Claude's web search?**

*I'd like to allow some sites and block others in the same Messages API request. And should I paste full URLs with `https://`?*

Neither will do. The web search tool takes `allowed_domains` or `blocked_domains`, and a request containing both is rejected with a 400 error. Use `allowed_domains` to include results only from the listed domains, or `blocked_domains` to exclude the listed ones. Write each entry as a bare domain without the scheme. A path after the domain is optional, so both `example.com` and `example.com/blog` are valid forms.

```json
{
  "type": "web_search_20250305",
  "name": "web_search",
  "allowed_domains": ["example.com/blog", "trusteddomain.org"]
}
```